Hold limits, expiry and ownership of tickets are rules that a backend can enforce itself, using the same approach Claude Commerce Agents prescribes for multi-step flows: state held per session, with an exception raised when a call comes too early. The model still needs to see what the engine reported, so an executor subclass relays those messages to it. Within Anthropic's anthropics/commerce-agents repository, the working case of this design is the ticketing engine in the entertainment example.